**Logging and observability under CMEK: audit logs, Activity Feed, OTel. Which side of the line are they on?**

All of them sit on Anthropic's side. With customer-managed encryption keys (CMEK) on Claude Platform, audit logs, the Activity Feed, and telemetry network traffic such as OpenTelemetry are encrypted with Anthropic's key. The placement is deliberate: it lets you maintain compliance even if your own key can't be used.

The settings of an OpenTelemetry destination are under Anthropic's key too, including the name, the endpoint URLs, and the request headers. Request header values are additionally write-only, so you can set them but API responses never return them.